# The Sell-Side Teaser in Anthropic's Investment Banking Plugin

Anthropic's GitHub repository anthropics/financial-services contains an Investment Banking plugin, and one of its skills, named `teaser`, drafts anonymous one-page company teasers for sell-side M&A (mergers and acquisitions) processes. A teaser in this sense is a compelling summary of a company that keeps the company's identity hidden. It is designed to gauge buyer interest before a non-disclosure agreement (NDA) is executed.

That purpose sets the tone of the document. According to the skill, "The teaser's job is to generate interest, not close a deal," so the text should be tight and compelling. The skill adds that less is more, and that a good teaser makes buyers want to sign the NDA to learn more.

Two further notes govern wording and numbers. Language should be aspirational but accurate: "leading", "differentiated" and "high-growth" are fine if they are true. Financial detail should be sufficient to qualify serious buyers, but not so extensive that "tire-kickers" waste the banker's time.

The skill reaches the finished document in four steps:

1. Gather inputs about the company and the intended buyers.
2. Build the teaser structure.
3. Run an anonymization check.
4. Produce the output.

The second step yields a single, professionally formatted page with five parts in this order: a header, a company description, investment highlights, a financial summary and a transaction overview. The third step then confirms that nothing on that page inadvertently identifies the company.